No step is needed to set up a Zoom Video SDK session before people arrive, and no numeric meeting ID of the kind used in Zoom Meetings is involved. Until a participant joins there is no session at all, and the first join brings it into being. The Zoom plugin's Video SDK reference skill for Claude, `build-zoom-video-sdk-app`, describes this by saying that sessions are created "just-in-time", not in advance.